**Pre-mortem: a reporting job that carries a partner's key**

Imagine a nightly reporting agent on Claude Managed Agents (beta header `managed-agents-2026-04-01`). It runs in a `limited` cloud sandbox, and its script authenticates with an API key owned by a partner company, which counts as another organization rather than the session's organization. Every error below reaches sandboxes in stages from December 14, 2026. Here is how each step would fail.

*Downloading last night's data.* The file download returns 404. A script that treats 404 as "no file yet" would skip the step quietly and hide the real cause. Uploads return 404 as well, while the other Files API requests return 403.

*Summarizing with a model.* Messages API requests return 403 with another organization's key, and so do Message Batches API, Models API and similar requests. One subset differs: a Messages API request that redeems a fallback credit can return 400 or 403, and it fails with 400 even when the key belongs to the session's organization.

*Looking up state.* Reading agents, sessions, environments, deployments, vaults or vault credentials returns 403. Reads of memory stores, memories and memory versions return 403 too, as does archiving a vault or a credential. With a key from the session's organization, the agent, session, environment, deployment, vault and credential reads would be unaffected.

*Starting the follow-up.* The job ends by triggering the partner's Claude Code routine. The routine's token counts as the key for that request, so a token owned by another organization gets 403. Trusting the partner's organization does not remove this error.

The action item is to relocate each of these calls out of the sandbox before the stages begin.